Five stages take a Zoom bot from preparation to a monitored live session. It begins with REST API calls before joining, then attempts the join and retries if needed. Third, it starts raw recording, and fourth, it processes the resulting media streams. The last stage watches the connection during the meeting. This sequence is the Meeting SDK bot flow set out in the Meeting SDK Bot (Linux) guide of the partner-built Zoom plugin for Claude.